**The Unified Claude switch in the Setup window**

The Unified Claude switch sets `desktopHome` in Claude Desktop. On third-party (3P) deployments, it took the place of three switches that v5.1231.0 (2026-11-10) removed from the Setup window: Chat, Cowork and Advanced file analysis. The removal started at 12:00 PM PT on November 10, 2026.